Lucía's floor-plan sketcher is an MCP App, an interactive UI that an MCP server renders in Claude. Saving notes as text works, but saving a drawing as an image fails with `Invalid params for ui/download-file`. The string she sends still begins with `data:`.

In the `contents` of an `app.downloadFile` request (`@modelcontextprotocol/ext-apps` 1.1.2 or later), text goes in the `text` field and binary data goes in the `blob` field. A `blob` must be standard base64 with no `data:` prefix, and one that isn't standard base64 makes the request malformed. Lucía strips the prefix and sends only the encoded bytes, held in `base64Image` in this TypeScript:

```ts
await app.downloadFile({
  contents: [
    {
      type: "resource",
      resource: {
        uri: "file:///plan.png",
        mimeType: "image/png",
        blob: base64Image
      }
    }
  ]
});
```

Her notes stay in `text`, unencoded.